Rowan, Rocket Money's Claude-based financial agent, handles routine tasks as deterministic code that an agent repairs when it fails. Chase Adams, VP of AI Engineering, described the pattern: "A cancellation should be codified into a procedure a computer runs over and over until it breaks, usually because a website changed. At that point an agent steps in, figures out where it broke, self-heals the process, and turns it back into code so it can run on autopilot again."